**Worked example: counting the MSCI Connector's tools by opening verb**

The MSCI Connector for Claude lists 24 tools. Each name begins with a verb, and every name except `calculate_metrics` then carries one of six labels: `index`, `pa`, `pci`, `tpm`, `rai` or `at`. Sorting the names by verb is a way to check the total.

1. **`get` (14 tools).** The index group supplies `get_index_dashboard`, and the `pa` label supplies `get_pa_help`. Three come from `pci`: `get_pci_user_profiles`, `get_pci_analysis_context` and `get_pci_measure_detail`. Three come from `tpm`: `get_tpm_logins`, `get_tpm_context` and `get_tpm_transparency_analysis`. All four `rai` tools are here: `get_rai_catalog`, `get_rai_metadata`, `get_rai_results` and `get_rai_reference_docs`. The last two are `get_at_server_info` and `get_at_server_auth`.
2. **`search` (5 tools).** Three are index data tools, namely `search_index_indexes`, `search_index_datapoints` and `search_index_securities`. The other two are `search_index_methodology` and `search_index_methodology_stack`.
3. **`fetch` (2 tools).** Both are index data tools: `fetch_index_data` and `fetch_index_timeseries`.
4. **`list` (1 tool).** This is `list_index_methodologies`.
5. **`read` (1 tool).** This is `read_at_instruction_guidance`, the only one of the three `at` tools that does not begin with `get`.
6. **`calculate` (1 tool).** This is `calculate_metrics`.

Adding the groups gives 14 + 5 + 2 + 1 + 1 + 1 = 24, which matches the number of listed tools. The sort also shows that `search`, `fetch` and `list` appear only in index tool names, while `get` appears with all six labels.